**StudyFetch and Spark.E: An AI Tutor Built on Claude**

StudyFetch is a small education company based in North America. It uses the Claude Platform to turn educational content into personalized learning experiences, and Anthropic's case study on the company reports that it scaled to serve millions of students globally.

The product's central feature is Spark.E, an AI tutor powered by Claude. Spark.E can analyze lectures, generate study materials and provide tutoring 24/7 in over 20 languages. A student can ask it questions about course material in natural language, and it tailors its explanations to individual learning styles.

Alongside the tutor, the platform performs what the case study calls content processing, which covers three jobs:

- analyzing and summarizing lectures, textbooks and course materials
- generating study guides and notes
- creating personalized practice tests based on course content

With Claude, StudyFetch processed and analyzed thousands of lectures and course materials daily.

These two sides of the product match the two reasons StudyFetch built on Claude from the start. One was Claude's ability to handle large amounts of educational content. The other was its natural communication style. Esan Durrani, StudyFetch's CEO and co-founder, recalled the company's first impression: "We saw immediately that Claude sounded much more human than other AI models." The case study does not say which Claude model gave that first impression. Durrani explained that students need to feel comfortable engaging with an AI tutor, and so "Our tutor, Spark.E, needs to sound friendly and natural—not like a robot."